`permissionMode` is an optional field of `AgentDefinition`, the TypeScript Agent SDK type for a programmatically defined subagent. It sets the permission mode for tool execution within that agent and takes a `PermissionMode` value: `"default"`, `"acceptEdits"`, `"bypassPermissions"`, `"plan"`, `"dontAsk"` or `"auto"`. Setting it does not guarantee that it takes effect, because the subagent inheritance rules decide when it applies.

```typescript
const agent: AgentDefinition = {
  description: "Use for planning changes",
  prompt: "You plan code changes.",
  permissionMode: "plan"
};
```